The `model` method on `MessageCreateParams.builder()` has a `String` overload in the Anthropic Java SDK, and that overload accepts every Claude model id. The SDK also ships typed `Model.*` constants, but they trail model launches, so a recent model may not have one yet. For a newly launched model, the `.model(String)` form is the one to use, as in this Claude API request for Claude Opus 5.6:

```java
MessageCreateParams params = MessageCreateParams.builder()
    .model("claude-opus-5-6")
    .maxTokens(16000L)
    .addUserMessage("Name three rivers in Europe.")
    .build();
```